**`onParticipantChange` (Zoom Apps SDK)**

`onParticipantChange` fires in the Zoom Apps SDK when participants join or leave a meeting. The event provides two fields. `action` is either `'join'` or `'leave'`, and `participants` is an array whose objects each hold `participantId`, `screenName` and `role`. Like other SDK events, it must be listed in `capabilities`, and its listener is registered after `zoomSdk.config()` succeeds.

```javascript
zoomSdk.addEventListener('onParticipantChange', (event) => {
  const { participants, action } = event;
  // action: 'join' | 'leave'
  // participants: [{ participantId, screenName, role }]
});
```